Legacy ZDR organizations on Claude Platform, those with legacy zero data retention, adopt customer-managed encryption keys (CMEK) one workspace at a time. During the attach step of setup, you switch the chosen workspace to Standard data retention (30 days), attach your key, and accept the data retention terms. Every other workspace in the organization stays on Legacy ZDR. In the workspace that has the key, retention can't be turned off later.